**Q: My reviewers love asking "what if we'd weighted cost differently?" Am I right that the Claude for Manufacturing trade study memo covers this every time, not only when the result is close?**

Yes. The decision memo of the trade-study-report skill has a section called Sensitivity finding, and it is always present, per the skill's `sensitivity-analysis.md` reference. A sensitivity finding reports how the outcome depends on the weights given to the criteria. It states whether the result is stable or fragile and, when it is fragile, the weighting at which it flips. The same analysis feeds the memo's ruled-out options: when an option never won under any plausible weighting, the memo says so, per the sensitivity analysis.